"Can we treat this as stable and build our whole login on it?" asks the CTO of a warehouse-inventory tool, after a teammate demos staff logging in with their Claude accounts.

The answer depends on the feature's release status. Signing in with Claude is a Beta Service, meaning prerelease software. Anthropic provides it under the developer's agreement with Anthropic, such as the Commercial Terms of Service, together with the Service Specific Terms.

Two consequences matter for the inventory tool. First, endpoints, parameters, and behavior can change during the beta, so code that works in the demo may need updates later. Second, the feature might not be suitable for production use. The CTO should read both sets of terms and weigh those two points before the warehouse floor depends on this login path.